**We hold credits and a discount. I want models ranked by sticker price, ignoring both. Possible?**

Yes, by changing the sort. The cost endpoint of the Usage and Cost Analytics API (beta) ranks rows by `amount` when you don't choose an order. Set `order_by` to `list_amount`, the cost at list prices:

```
GET /v1/organizations/analytics/cost?starting_at=2026-09-01T00:00:00Z&ending_at=2026-10-01T00:00:00Z&group_by[]=model&order_by=list_amount
```

Each row still carries both figures. `amount` is the cost after discounts but before any credits are applied, so your credits don't lower it. The remaining `order_by` value is `time`. On raw HTTP calls, send the `anthropic-beta: analytics-usage-cost-2026-08-24` header along with an `anthropic-version` header.